Halfway through replacing hand-built HTTP calls with the Python SDK, a developer at a ski resort operator wonders whether to carry over a special header that the old Slack-configuration script attached to each request.

The header value still matters, but the code no longer has to set it. The Claude Tag API, which configures Claude Tag (Claude as a teammate in Slack), is a beta for Claude Enterprise organizations. Every request to it must carry `experimental-claude-tag-2026-10-21` in the beta header. The SDK sends that value automatically, and so does the `ant` CLI:

```python
import anthropic

client = anthropic.Anthropic()
workspaces = client.beta.organization.claude_tag.slack_workspaces.list()
```

No header appears in this Python call. Any remaining script that builds raw HTTP requests must keep adding the value itself on every request.